The seating planner that a wedding-venue company is prototyping skips client libraries and sends its own HTTP requests to the Claude API. Its developer puts the OAuth token from her `ant` CLI login on `Authorization: Bearer`, as required, and still gets a 401.

One extra header is worth trying: `anthropic-beta: oauth-2025-04-20`. The Python and TypeScript SDKs attach it by themselves whenever they use an OAuth or federation token, while a hand-built request carries only the headers its author wrote.

```sh
curl https://api.anthropic.com/v1/messages \
  -H "Authorization: Bearer $(ant auth print-credentials --access-token)" \
  -H "anthropic-version: 2026-10-21" \
  -H "anthropic-beta: oauth-2025-04-20" \
  -H "content-type: application/json" \
  -d '{"model": "claude-opus-5-6", "max_tokens": 1024, "messages": [{"role": "user", "content": "Hello"}]}'
```

The documented curl example for `/v1/messages` leaves this header out, so it is something to try after a 401 rather than a stated requirement of every call.